After a confusing week of configuration changes, the lead engineer at a farm-equipment rental platform starts stitching together her own application logs to reconstruct what happened across the company's Claude Platform on AWS organization.

A ready-made record exists. The Activity Feed of the Compliance API is the organization-wide audit log, and it includes access transparency events. It is read through one route:

```text
GET /v1/compliance/activities
```

Her role needs the IAM action `aws-external-anthropic:ListComplianceActivities`. Because the action is account-scoped, the statement must use `Resource: "*"`, and a workspace ARN has no effect there. Permission alone is not enough, though: until the Compliance API has been set up for the organization, the route responds with an error. She completes that setup first and then calls the feed.